**Glossary: ways a Claude Security scan departs from the full matrix**

The Claude Security plugin for Claude Code uses an inventory step to partition a repository into components, which researcher agents then examine as a full component matrix. Its report spec requires the Coverage section of CLAUDE-SECURITY-RESULTS.md to disclose departures from that shape. According to the spec, this section is what makes the rest of the report trustworthy, because knowing what was not looked at lets a reader calibrate everything else.

**coverage.skippedComponents**: areas deliberately left unexamined. Every entry holds the paths and a one-line reason, for instance vendored, generated or documentation code. The report states the reason instead of letting the area vanish, and treats a purposeful skip as disclosure, not failure.

**coverage.inventoryFallback**: set when the inventory's partition was not used and the entire tree was read as a single component. Coverage is complete but coarser. Three reasons exist:

- **"incomplete-partition"**: the inventory's answer would have credited coverage it never named, either by skipping the whole target or by offering nothing but paths climbing out of the tree. The rejections are listed in coverage.inventoryRejected.
- **"inventory-failed"**: the inventory did not answer.
- **"empty-partition"**: the inventory answered with nothing.

**coverage.collapsed**: has the value "small-scope" when a small scope at medium effort ran with one researcher in place of the matrix. The report gives coverage.scopeFiles and calls the run a fast targeted pass. Its findings are still panel-verified, but it is not an exhaustive read.